Henrik, a platform architect at a logistics firm, wants an in-house catalog of the Model Context Protocol (MCP) servers that his teams have written. He has begun sketching his own endpoints for listing them and worries that the shape will match nothing else. The MCP Registry API Specification already addresses this. It is an OpenAPI spec, maintained by the MCP Registry Working Group, that defines how any registry exposes MCP server metadata, and "any" includes private registries as well as the official one. Henrik can design his catalog's interface against that spec in place of his sketch. He should plan to write the implementation himself, because the official registry's codebase supports only the official instance and is not intended for external deployments.